Linking Claude to a person's existing email, calendar, files and chat is the topic of a one-hour live session set for 10:00–11:00 AM PT on December 18, 2026. A live question-and-answer period was scheduled to follow the 60-minute presentation. Anthropic organized the event together with Andela, its partner, and gave it the title "Connectors: put Claude to work in the tools you use every day."